**Claude Code routine fire endpoint: the success response**

`POST https://api.anthropic.com/v1/claude_code/routines/{routine_id}/fire` is the experimental endpoint that starts a run of a Claude Code routine, a saved set of prompt, repositories and connectors on Claude Code on the web. On success it answers `200 OK` with three string fields:

```json
{
  "type": "routine_fire",
  "claude_code_session_id": "session_01HJKLMNOPQRSTUVWXYZ",
  "claude_code_session_url": "https://claude.ai/code/session_01HJKLMNOPQRSTUVWXYZ"
}
```

`type` is always `routine_fire`, `claude_code_session_id` identifies the session created for this run, and `claude_code_session_url` links to it. Callers need a Pro, Max, Ultra, Team, or Enterprise plan with Claude Code on the web enabled. Response shapes might change.